**Which charsets a Plugin upload may declare**

A `multipart/form-data` upload that creates a Plugin through `POST /v1/organizations/plugins` has four safe choices for the charset in its `Content-Type` header: UTF-8, ISO-8859-1, US-ASCII, or none at all. A header that leaves the charset out looks like this:

```bash
-H 'Content-Type: multipart/form-data'
```

When the header names any other charset, Create Plugin answers with HTTP 400 and sets `error.details.error_code` to `unsupported_charset`. Create Plugin belongs to the Plugins API, which Claude Enterprise organizations can use unless HIPAA readiness is enabled; Claude Platform (Claude Console) organizations have no access.